# Five mistaken beliefs about programmatic tool calling

Programmatic tool calling lets Claude call your tools from code inside a code execution container on the Claude API. It requires code execution tool version `code_execution_20260120` or later and a supported model such as `claude-opus-5-6`. Claude Haiku 4.5 is not supported. A "continuation" below means the request that returns a tool result to paused code.

**"Many items always mean many trips through the model."** Batch processing with loops avoids that. Claude writes a single script that awaits the same tool once for each item, which cuts N model round trips, such as one for every sales region, down to 1.

**"Every row my tool returns lands in Claude's context."** The code handles large result sets before anything goes back to Claude. Tokens are saved because only the aggregated conclusion is returned.

**"I can add a text note beside the result."** The user message carrying the result may contain only `tool_result` blocks. This is one of three details that matter on the request. The other two are passing the `container` ID from the paused response and sending the same `tools` array as the original request.

**"The script is already running, so `tools` no longer matters."** Resumption depends on this entry still being present:

```json
{"type": "code_execution_20260120", "name": "code_execution"}
```

The definitions on the continuation are also the ones available to Claude and to the script for the rest of the turn.

**"After one result, the answer arrives."** It may. The resumed code processes the result and then either finishes, letting Claude continue the turn, or pauses again with further programmatic `tool_use` blocks that need their own results.